**Where the Zoom plugin lists Whiteboard endpoints**

A developer who needs to find which endpoints Zoom offers for whiteboards can consult a list built from Zoom's own specification. The official Zoom API Hub publishes an OpenAPI document at https://developers.zoom.us/api-hub/whiteboard/methods/endpoints.json, and its `paths` object supplies the methods and paths for that list. The resulting inventory ships with the partner-built Zoom plugin for Claude, found in Anthropic's knowledge-work-plugins repository on GitHub, as part of the plugin's rest-api skill. Its filename is `skills/rest-api/references/whiteboard.md`.